A developer building a recipe suggestion app in .NET is unsure how to turn a user's question into a Claude API call, and expects to assemble JSON strings and parse the reply by hand.

The Anthropic C# SDK follows one pattern for requests. You build an instance of a `Params` class, which holds the request's values, and pass it to the corresponding client method. When the response arrives, the SDK deserializes it into an instance of a C# class. For messages, `client.Messages.Create` takes a `MessageCreateParams` and returns a `Task<Message>`:

```csharp
using Anthropic;
using Anthropic.Models.Messages;

AnthropicClient client = new();

MessageCreateParams parameters = new()
{
    MaxTokens = 1024,
    Messages = [new UserMessageParam { Content = "Suggest a dinner using leeks" }],
    Model = Model.ClaudeOpus5_6,
};

var message = await client.Messages.Create(parameters);
```

Awaiting the task gives the recipe app a typed `Message`, so the developer writes no JSON parsing code.